Before sending a crew out, a roofing company's scheduling tool asks Claude about conditions at the job site. The developer gave Claude a `get_weather` function and is now searching the reply's prose for a city name to pass to it.

No text parsing is needed. When Claude calls a function that the application runs, the Messages API response includes a `tool_use` block, which states the call in fields. `name` is the tool, `input` holds the arguments, and `id` identifies the call. With the Python SDK, where `response` is the result of `client.messages.create`:

```python
import json

tool_use = next(block for block in response.content if block.type == "tool_use")
print(f"Claude called {tool_use.name} with {json.dumps(tool_use.input)}")
```

For a question about San Francisco, example output reads `Claude called get_weather with {"location": "San Francisco, CA"}`. The scheduler passes `tool_use.input` to its lookup and keeps `tool_use.id` for returning the result.